# The competitive-brief Skill: Purpose and Structure

The competitive-brief skill belongs to the product-management plugin in Anthropic's GitHub repository anthropics/knowledge-work-plugins. A skill here is a file of instructions that Claude follows for a particular job, and this one creates a competitive analysis brief for one or more competitors or for a feature area. Its usage line is:

```
/competitive-brief $ARGUMENTS
```

The argument is a competitor or a feature area, as the skill's argument hint, `<competitor or feature area>`, indicates.

Four kinds of work call for the skill, according to its description: informing product strategy or feature prioritization, building sales battle cards, preparing board or investor materials, and deciding where to differentiate versus achieve parity with competitors.

The workflow has four steps in a fixed order. Claude is told first to scope the analysis, then to research, then to generate the brief, and last to follow up with the user.

The third step produces a document with seven sections:

1. Competitor Overview
2. Feature Comparison
3. Positioning Analysis
4. Strengths and Weaknesses
5. Opportunities
6. Threats
7. Strategic Implications

The order moves from description to judgment. The first four sections set out who the competitors are, what their products do, how they present themselves and where they excel or fall short. Opportunities and Threats then consider what this means for the user's own position, and Strategic Implications ties the analysis back to product strategy.